Anthropic's Claude Platform guide on increasing output consistency groups its advice into four prompting techniques. A developer can specify the exact format that Claude should produce, prefill the start of Claude's response, constrain the output with examples, or ground the answers in retrieval. All four serve one goal, which is making Claude's responses more consistent. One of them has a model limit: prefilling is not supported on Claude 4.6 and later models or on Claude Mythos Preview.